**Q: New to MCP here. My client supports both the old and new protocol and launches servers over stdio. How does it figure out that a server is an old one?**

By probing. In Model Context Protocol revision `2026-07-28`, a client that supports both styles is called dual-era, and a server on `2025-11-25` or earlier, which expects an `initialize` handshake, is called legacy. Over stdio, the dual-era client first sends `server/discover`. A legacy server responds with an error that is not a recognized modern error, or the probe times out. In either case the client falls back to `initialize`, and the connection works. An `UnsupportedProtocolVersionError` is different: it identifies a modern server, so the client retries with a supported version and doesn't fall back.